The smb-onboard skill in Anthropic's Small Business plugin fixes the order of its setup steps. After the owner connects a tool, it tells Claude to run the prove-value demo, a real run using that tool, before starting the interview about the business. The rule applies every time and without exception, even when the connection took a long time. In the skill's example, QuickBooks goes live, Claude runs `cash-flow-snapshot` on the last 30 days of cash flow and shows the results, and the questions follow.